Working in Asana, Slack or Figma without leaving a Claude chat for another tab was the purpose of a feature Anthropic launched on January 26, 2026. From that date, users could open such work tools and interact with them directly in the conversation. Anthropic calls these in-chat tools interactive connectors, and the technology behind them is MCP Apps.